Direct quotes and citations each support a technique for reducing hallucinations, which are unsupported statements presented as fact, in applications on Claude Platform. The first technique grounds Claude's responses in direct quotes, so that an answer rests on exact wording. The second verifies Claude's claims with citations. Allowing uncertainty is a third technique directed at the same problem.